Study Population and Description of Sites are two rows of the Synopsis table in the clinical-trial-protocol skill from Anthropic's anthropics/healthcare repository. Study Population gives target enrollment (N=X), age range, health status (healthy volunteers vs patients), a 1-2 sentence summary of key inclusion criteria and a 1-2 sentence summary of key exclusion criteria. Description of Sites states whether the trial is multi-site or single-site, its geographic location (US sites or international, with countries specified) and the approximate number of sites.